**`import anthropic`: the opening lines of a Python tool use program**

`import anthropic` loads the Python SDK for the Claude API, and `anthropic.Anthropic()` creates the client on which `client.messages.create` is later called. The constructor takes no key in this setup. The client reads `ANTHROPIC_API_KEY` from the environment, so that variable holds the API key while the code itself contains none.

```python
import anthropic

client = anthropic.Anthropic()
```

Tool definitions and requests come after these two lines.